Auditability, data residency and access policy as code were three controls that Smartsheet already had when it decided to deploy AI company-wide. The question at that point went beyond which model performed best: the company also asked whether it could govern the AI the way it governs everything else. Claude inherited all three controls because Smartsheet routed it through Amazon Bedrock, an AWS service. That account comes from Ravi Soin, Smartsheet's Chief Information & Security Officer, as quoted in the case study that Anthropic published about the company.